**Q: My consolidated workbook from the claude-for-manufacturing plugin came out with no `inventory` tab. I assume the skills treat that as nothing on hand?**

They don't. Under the plugin's consolidated dataset contract, a skill that finds a tab missing entirely reports on what exists, names the missing entity and never treats it as empty.

Inventory has its own rule. Without that tab, `ncr-writeup`, the skill that writes up NCRs (nonconformance reports), cannot place parts from the dataset. It asks location by location, or it reads the ERP (NetSuite or Infor M3) or an inventory export. Each answer it gets is recorded as unverified until confirmed, and the absence of the tab is never read as zero on hand.